**One project, two rows**

Scripts that assume exactly one row per claude.ai project can understate a project's cost. In Claude Enterprise reports from the Usage and Cost Analytics API grouped by `claude_project_id` (beta, with access to project tags required), the same project may show up twice, once under each of two IDs. The cause is an upgrade: a project that was upgraded to the new projects experience can be listed under both IDs.